A senior associate at a small commercial firm begins most matters from scratch: reading an agreement line by line, gathering background material, then facing an empty page. He wants to know which of those stages an AI system could begin for him, and whether his firm would have to work somewhere unfamiliar.

Anthropic addresses both points in its on-demand webinar "How legal teams can get started with Claude," under the topic "Where Claude fits in legal work." The session shows Claude taking the first pass on three kinds of task: a contract review, research and drafting. All three match the stages that he described.

On his second concern, the webinar shows Claude doing this first pass while working from systems that legal teams already use. Robert Mahari, Head of Claude for Legal at Anthropic, presents the 45-minute session.